# Decision guide: which spend limit stopped Code Review?

Code Review in Claude Code skips a pull request when your organization's budget can't cover the review. Claude then posts a comment on the pull request that opens with "⚠️ Code review skipped". A check run titled **Code review declined** accompanies it in some cases but not all, so rely on the comment. Its wording identifies the reason.

| Phrase in the comment | Cause | Ways forward |
| :- | :- | :- |
| "has reached its monthly code review spending cap" | The monthly spend limit for Code Review was reached | Wait for the next billing period to start, or have an Owner raise the limit |
| "monthly spend limit for this repository is used up" | This repository's own monthly limit has too little left for another review | Have an Owner raise it, or wait for the reset on the first of the month (UTC) |
| "has no extra usage available to pay for this review" | The organization's usage credits balance is empty, or its overall monthly spend limit was reached | Have an Owner add usage credits or raise that limit |
| "is too low to start another review" | The remaining budget or balance is smaller than the expected cost of one review | Have an Owner raise the limit or add usage credits |

The first two rows offer a choice between waiting and asking, and their reset dates are defined differently: the Code Review cap follows the billing period, while repository spend resets on the first of the month in UTC. The third phrase covers two separate causes, so the Owner needs to check whether the credits balance or the overall limit is responsible. The fourth can appear while some money remains, because the comparison is with the expected cost of a single review.